Troubleshooting a tripped circuit breaker by editing settings has a side effect in Inference hooks for Claude Enterprise. Say an Owner rotates the signing secret while investigating the failed AI security server. That edit, like an edit to any other Inference hooks setting, halts the background tests that could have reset the breaker without intervention. A manual reset is now required: once the server has been fixed, the Owner switches **Enforce verdicts** on again.